A headteacher hears staff worry that software will start sending comments to pupils without any adult seeing them first. In Pratham's Anytime Testing Machine, which uses Claude to grade practice exams and write feedback, a core design principle prevents that: teachers review and can refine AI-generated feedback before it reaches students. The principle reflects Pratham's belief that the teacher's role becomes more important, not less, when AI enters the classroom. Teachers reported that automating the grading frees them to focus on targeted instruction rather than administrative work. Sravana Chandra, Pratham's AI Lead, noted: "Teachers feel empowered because they remain the final evaluators who validate AI feedback before it reaches the student."